HTTP/1.1 upgrade support, room for binary messages up to 128 KiB, and forwarding of binary messages, pings, and pongs with no added delay are conditions for a forward proxy that inspects all connections of an MCP tunnel stack in Claude Enterprise. They apply to two hostnames, `elm.relay.anthropic.com` and `maple.relay.anthropic.com`. The traffic in question is the tunnel client's WebSocket connection, which every call shares.